**How to list Compliance API local sessions by creation date**

Local sessions are Claude conversations that run on users' machines, such as Claude Code in a terminal. A Claude Enterprise organization lists them with a Compliance Access Key.

1. **Send the first request.** This cURL call asks for sessions created since July 1, 2026:

```bash
curl --fail-with-body -sS -G \
  "https://api.anthropic.com/v1/compliance/apps/sessions/local" \
  -H "x-api-key: $ANTHROPIC_COMPLIANCE_ACCESS_KEY" \
  -H "anthropic-version: 2026-10-21" \
  --data-urlencode "created_at.gte=2026-07-01T00:00:00Z" \
  --data-urlencode "limit=100"
```

2. **Narrow by time.** The list covers every linked organization your key can read and, unlike the remote session list, cannot be filtered by organization or user. Use `created_at.gte`, `created_at.gt`, `created_at.lt`, and `created_at.lte`, each with an RFC 3339 timestamp that includes a UTC offset. An upper bound must fall after the lower bound. Equal values are accepted only when `created_at.gte` is paired with `created_at.lte`, and any other non-increasing range returns 400 Bad Request.

3. **Read the metadata.** Each item in `data` has `type` set to `compliance_local_session`, plus `id`, `organization_uuid`, `workspace_id`, `user` (with `id` and `email_address`), `product_surface`, `created_at`, `updated_at`, and `tags`. Transcript content is not included.

4. **Follow the pages.** Sessions arrive newest first by `created_at`, with ties settled in a fixed server-side order. `limit` defaults to 100 and can go up to 500. Copy `next_page` into the `page` query parameter of the following request, and finish when `next_page` is `null`. Paging runs forward only, and no `has_more` field exists.

5. **Finish within 24 hours of starting.** A cursor older than that still works, but it is checked again against the current retention boundary. Sessions whose oldest retained activity is about to age out can then be skipped.